**Stepping down from my admin role: will the keys I made get weaker?**

*I'm moving to a different team, and my role in our Claude Enterprise organization is being lowered next week. I built two integrations on Admin API keys that I created. Should I warn people that writes will start failing?*

No warning is needed. Lowering the creator's role does nothing to an Admin API key: each key stays active and keeps exactly the scopes (permissions such as `read:members` or `write:members`) that it was given originally. Keys belong to the organization rather than to an individual, so your role and the key's scopes are separate things. A key that could write members before your change can still write members after it, and its secret still works for anyone who holds a copy, you included.